**Decision guide: which object to call in the Zoom Video SDK for Linux**

Much of the work in the Zoom Video SDK for Linux begins with a choice between two objects: the root `IZoomVideoSDK` singleton and the `IZoomVideoSDKSession` that describes the session. The assignments below come from the video-sdk skill in the Zoom plugin for Claude.

**If the app needs event callbacks,** use the singleton, which provides `addListener()` and `removeListener()` for their registration.

**If the app needs to know whether it is currently in a session,** call `isInSession()`, also on the singleton.

**If the app needs facts about the session,** fetch the session object with the singleton's `getSessionInfo()`. That object answers through `getSessionName()`, `getSessionID()`, `getSessionPassword()` and `getSessionHost()`.

**If the app needs users,** stay on the session object and pick one of three methods according to who should be included.

| Who is wanted | Method | Return type |
|---|---|---|
| The current user | `getMyself()` | `IZoomVideoSDKUser*` |
| Everyone, self included | `getAllUsers()` | `IVideoSDKVector<IZoomVideoSDKUser*>*` |
| Remote users, self excluded | `getRemoteUsers()` | `IVideoSDKVector<IZoomVideoSDKUser*>*` |

**If the app needs a feature,** go back to the singleton, whose `get*Helper()` methods return the feature helpers.

**If the app needs settings,** three settings helpers exist. Audio settings use `IZoomVideoSDKAudioSettingHelper` from `getAudioSettingHelper`, video settings use `IZoomVideoSDKVideoSettingHelper` from `getVideoSettingHelper`, and share settings use `IZoomVideoSDKShareSettingHelper` from `getShareSettingHelper`.